**CreateDoc and DeleteFile**

`CreateDoc` and `DeleteFile` are operation IDs in the Zoom Docs API, both under the File Management tag. `CreateDoc` creates a new file with a POST to `/docs/files`. `DeleteFile` deletes a file with a DELETE to `/docs/files/{fileId}`, where `fileId` identifies the file. The Zoom plugin's Zoom Docs reference in Anthropic's knowledge-work-plugins repository lists them this way, relative to the base URL `https://api.zoom.us/v2`:

```
POST   /docs/files            CreateDoc
DELETE /docs/files/{fileId}   DeleteFile
```